**Worked Example: Denying a Tool Call by Take-Over in TypeScript**

Suppose a Claude agent on the TypeScript SDK's tool runner (beta) has a `send_email` tool, and an operator wants to veto individual calls. A manual loop is the recommended design for approval, but some SDKs also offer a take-over, in which the loop code answers Claude's tool calls in place of the runner.

**Step 1.** Read the message that the runner yields. It arrives before the tools execute, so the tool call can be shown to the operator.

**Step 2.** If the operator refuses, build `toolResults` with one `tool_result` for every call in the message.

**Step 3.** Push the assistant turn and the results together:

```typescript
runner.pushMessages(
  { role: "assistant", content: message.content },
  { role: "user", content: toolResults }
);
```

The function is skipped when every call has a `tool_result`. Pushing only the assistant turn lets the tools run.

**Step 4.** Limit the number of turns so that the run stays bounded.

**Porting the example.** The pattern does not carry over to all languages. After a take-over in Python or C#, the tool function executes anyway, and the Go runner has no take-over. A port to any of those three SDKs must check approval inside the tool function and return a "user declined" result without sending the email. That in-function gate also works in TypeScript.